draft-kelley-webbotauth-sail-00 gives the technical details of the publication format used for https://claude.com/.well-known/sail, along with considerations around using it. That file is where Anthropic lists, under Claude-Agent, the IP addresses of the hosted browsers that some Claude products use for user-directed tasks. The draft is not yet a standard, so it may evolve over time.